**What did Anthropic actually claim Claude Opus 4.6 does better than other models for finance work?**

In "Advancing finance with Claude Opus 4.6," published on February 5, 2026, Anthropic named three areas. It said Claude Opus 4.6 was substantially better than other models in the market at financial reasoning, at multitasking, and at maintaining focus over longer multi-step tasks. That comparison is Anthropic's own claim about the market at the time of publication. The article also described the model as something professionals can use to make decisions based on accurate information and clear analysis, and said it produces deliverables with real polish.